**Reading a project's prompt and claude.ai link**

What a project is called, how it is described and which custom prompt it uses can all be read through the "Get project details" endpoint of the Claude Compliance API, `GET /v1/compliance/apps/projects/{project_id}`. Those values arrive as `name`, `description` and `instructions`, where the last might read "Focus on concise, actionable answers." The response can also give a link for viewing the project in claude.ai, although the value may be null. That URL is in `href`.